Hiro manages endpoints for a telehealth provider and prefers to freeze software: he packages one build, deploys it everywhere and leaves it alone for a year. He planned to do the same with Claude Desktop before the company's Claude Enterprise organization gets the HIPAA configuration.

A frozen build won't hold up. The HIPAA configuration requires Claude Desktop v2.19675.0 or later, so his first job is to check installed versions and update any computer below that. For organizations with the HIPAA configuration, Anthropic's servers reject requests from versions older than the minimum version. Anthropic also raises the minimum version over time, which means a build that meets the requirement at rollout can fall below it later.

Hiro has two routes. He can leave automatic updates on, or, if he turns them off with the `disableAutoUpdates` key, he deploys each new version with his device management tool.